**Hi! I inherited a service whose config has a comment saying "use the pinned one, not the alias." The author has left, and I honestly don't know what either word means for Claude models. What should I read before I touch it?**

Read "Model IDs and versioning" in the Claude Platform docs: https://platform.claude.com/docs/en/about-claude/models/model-ids-and-versions. It explains how model IDs, aliases and pinned snapshots work, which covers both words in that comment.

While you're in the config, note which platform the service calls, because the ID for one model can vary. Claude Fable 5 is `claude-fable-5` on the Claude API, Microsoft Foundry, Claude Platform on AWS and both Google Cloud offerings, `anthropic.claude-fable-5` on Amazon Bedrock, and `global.anthropic.claude-fable-5` on Amazon Bedrock (bedrock-runtime).